# Code review: a script that lists keys for one service account

The change under review calls the Claude API's List API Keys endpoint (beta organization API), which returns the organization's API keys in pages. The author wants the keys that act as a given service account, starting with the page that follows a previous result.

```bash
curl -G https://api.anthropic.com/v1/organizations/api_keys \
    -d "created_by_user_id=$SERVICE_ACCOUNT_ID" \
    -d "status=enabled" \
    -d "before_id=$LAST_ID" \
    -H "Authorization: Bearer $ANTHROPIC_API_KEY"
```

**The method and path are right.** The endpoint is `GET /v1/organizations/api_keys`, and `-G` makes curl send the values as a query string.

**The identity filter is wrong.** `created_by_user_id` expects the ID of the User who created a key. The filter for the user or service account that a key acts as is `principal_ids[]`, an array of strings. Guard against an unset shell variable after the fix, because an empty `principal_ids[]` value matches keys that act as neither a user nor a service account.

**`enabled` is not a listed status.** The allowed values are `"active"`, `"archived"`, `"expired"` and `"inactive"`.

**The cursor points backward.** `before_id` returns the page immediately before the given object. The following page comes from `after_id`.

Revised request:

```bash
curl -G https://api.anthropic.com/v1/organizations/api_keys \
    -d "principal_ids[]=$SERVICE_ACCOUNT_ID" \
    -d "status=active" \
    -d "after_id=$LAST_ID" \
    -H "Authorization: Bearer $ANTHROPIC_API_KEY"
```

A follow-up change could support listing by Workspace through `workspace_id`, which filters keys by Workspace ID.